# Worked example: reading tool additions in a Claude API compaction block

Under the compact-2026-09-04 beta of the Messages API, a `compaction` block (a summary replacing earlier messages) may include `tool_changes`. Suppose a response contains this array:

```json
[
  {"type": "tool_addition", "tool": {"type": "tool_reference", "name": "get_order"}},
  {"type": "tool_addition", "tool": {"type": "mcp_tool_reference", "server_name": "tracker", "name": "search_issues"}},
  {"type": "tool_addition", "tool": {"type": "mcp_toolset_reference", "server_name": "wiki"}},
  {"type": "tool_addition", "tool": {"type": "tool_definition", "definition": {
    "type": "custom",
    "name": "get_stock",
    "description": "Look up the stock level of an item",
    "input_schema": {"type": "object",
      "properties": {"sku": {"type": "string"}}, "required": ["sku"]},
    "allowed_callers": ["direct"]
  }}}
]
```

Every `tool_addition` reports a tool that the compacted range made available, and the four entries show the four forms `tool` can take.

The first names `get_order` as the model calls it; that tool was declared in `tools` or defined by an earlier `tool_addition`. The second picks out a single MCP tool through its server and its name there. The third covers every tool in the `wiki` server's toolset.

The fourth carries a definition by value, the one in effect at the end of the range. Its `definition` is what was originally sent, shaped as a `tools` entry but with no `cache_control`. For a custom tool, `name` and `input_schema` are the non-optional fields. The schema is a JSON schema with `type: "object"` and optional `properties` and `required`, and it fixes the shape of the `input` the model produces. Optional fields are `type` (`"custom"` or null), `description`, `defer_loading`, `eager_input_streaming`, `input_examples`, `strict` and `allowed_callers`, whose values are `direct`, `code_execution_20250825`, `code_execution_20260120` and `code_execution_20260521`.

All four entries are sent back unchanged.